Has the agent reached the message a client just sent, or is it still waiting behind earlier events? In Claude Managed Agents, one field on the session event stream answers that. While a client-sent `user.message` or `user.interrupt` waits in the queue, the field reads `null`; when processing of the event finishes, it holds an ISO 8601 date and time. That field is `processed_at`, and every event on the stream has it. Expect it to be filled from the start for `user.tool_result`, `user.custom_tool_result` and `user.define_outcome`, which do not queue.